**No API error, yet the outcome goes unreported**

A request succeeds, the index rebuild is done, and Claude calls `wait` without telling the user the result. One possible cause is a block like this, built after the application dropped an empty response:

```json
{ "type": "tool_result", "tool_use_id": "toolu_04", "content": "Rebuild 9 is still running. Rebuild 9: complete, 12 indexes." }
```

The Claude Messages API accepts text from both results in one block, but the leftover "still running" can lead Claude to wait. With async tools, a call's first running result should be replaced by the final result alone.